**Audit by absence: what a customer sandbox must lack**

Much of the setup for an agent sandbox under Linked billing consists of leaving things out. Linked billing belongs to the Claude Platform OAuth beta, and the sandbox is meant to hold one credential: an OAuth access token that bills only the customer it serves. An auditor can search for the following items and treat each find as a defect.

**A refresh token.** It stays with the back end, which refreshes the tokens and sends every new access token in.

**A `client_id` in the profile.** The profile at `configs/customer.json` should read:

```json
{"version": "1.0", "authentication": {"type": "user_oauth"}}
```

A `client_id` makes the SDK expect a refresh token in the file and perform the refresh itself, which conflicts with keeping that token out.

**Competing credentials.** Each one can take precedence over the profile. Look for `ANTHROPIC_API_KEY` and `ANTHROPIC_AUTH_TOKEN`, for Claude Code's `CLAUDE_CODE_OAUTH_TOKEN` variable and `apiKeyHelper` setting, and for any other credential.

**A mounted identity token or a route to a cloud metadata server.** Either could give the sandbox a JWT matching your app's client authentication or one of your federation rules. Sandbox code could then authenticate as the app itself or as one of your service accounts.

Two environment variables must be present: `ANTHROPIC_CONFIG_DIR`, set to the configuration directory, and `ANTHROPIC_PROFILE`, set to `customer`.

The audit has one item outside the sandbox. Confirm that the team read section 4.1(b) of the Linked Billing Beta Terms before running agents this way, and that any question about it went to the Anthropic account team.